**The Outcomes grader and its loop**

The grader in Outcomes, part of the Claude Managed Agents beta, is the agent that checks a writer agent's deliverable. It cannot see the writer's reasoning, so it has no idea which shortcuts were taken. Once a writer turn ends, the grader rereads the artifact against your rubric. It either passes the artifact or hands back a list of gaps, criterion by criterion. The writer revises, and the cycle repeats up to a cap that you set.